**Q: I'm new to Zoom's OAuth scopes and using the Zoom plugin for Claude. The user-management part of its scope list looks huge. How is it laid out?**

The partner-built Zoom plugin in anthropics/knowledge-work-plugins includes a granular OAuth scopes reference, a set of tables that pair Zoom API endpoints with their scope strings. It splits the Zoom User product into three groups, and the prefix of a scope tells you which group it belongs to:

- Divisions endpoints use scopes prefixed `division:`, such as `division:read:division:admin`.
- Groups endpoints use scopes prefixed `group:`, such as `group:read:group:admin`.
- Users endpoints use scopes prefixed `user:`, such as `user:read:user`.

If you know whether your call concerns a division, a group or an individual user, you know which of the three tables to check.